Help desk tickets keep reaching Ngozi, an IT administrator, from staff who say a Claude Code slash command doesn't exist on their machines although a friend elsewhere uses it daily. The screenshots show only "Unknown command", so people retype it, assuming a spelling mistake.

A command in Claude Code can be off because of the user's provider, their sign-in, or an environment variable such as `DISABLE_TELEMETRY`. Version 2.1.326, released on November 16, 2026, made commands that are off for those reasons say why instead of showing "Unknown command".

Ngozi's first step is to have the person run:

```bash
claude --version
```

On 2.1.326, trying a command that is off for one of those reasons produces an explanation she can act on. The release changed the message; it didn't report turning any such command on.